**I add the compaction beta header to the request that asks for the summary. Once I've got the summary, I assume I can go back to plain requests without it?**

No, the header has to stay. Server-side compaction in the Claude API, where a summary written by Claude replaces older messages, is a beta feature turned on by `compact-2026-09-04`. The summary arrives in a compaction block, and every later request carries that block in its messages, so each of them needs the header as well.

A follow-up request in Python, where `history` now starts with the compaction block and `system` and `tools` are the agent's usual ones:

```python
response = client.beta.messages.create(
    model="claude-opus-5-5",
    max_tokens=16000,
    betas=["compact-2026-09-04"],
    system=system,
    tools=tools,
    messages=history,
)
```